To answer questions and implement code changes on pull requests and issues, Claude is given two categories of tools: GitHub APIs and file operations. A workflow that needs more than these can turn on additional tools through configuration. This arrangement appears under the heading "Flexible Tool Access" in the feature list of Claude Code Action (anthropics/claude-code-action).